**Am I right that Claude Platform can move the cache breakpoint along for me as a chat gets longer?**

Yes, that is what automatic caching does. On Claude Platform, you can set automatic caching so that the cache breakpoint is applied to the last cacheable block of the request. As the conversation grows and new content is added at the end, the breakpoint moves with it. Anthropic lists moving the breakpoint as the conversation grows among its lessons for managing the prompt cache, the saved processing state that Claude reads back when a request starts with the same prefix as an earlier one.